An IT administrator at a publishing house is switching identity providers. Her plan has three steps: register the new provider with the Claude API organization, edit each existing federation rule to point at it, and retire the old one. The middle step is not possible. In Claude API workload identity federation (WIF), each rule references a federation issuer (a registered external OIDC identity provider), and a rule's issuer cannot be changed.

She has two options for the live rules that reference the old issuer: archive them, or recreate them against another issuer. This work comes before calling the beta Archive Federation Issuer endpoint, `POST /v1/organizations/federation_issuers/{federation_issuer_id}/archive`, because that endpoint answers HTTP 400 while any non-archived rule still references the issuer. The archive call needs an `org:admin` OAuth access token; Admin API keys are refused.